**Q: My Claude Tag gateway sample config has an `organization_principals` entry covering all our agents. That should also cover the connection check's control agent, no?**

No. In anthropics/claude-tag-wif-gateway-sample, an `organization_principals` entry never matches the reserved control agent, so an exact pin is still required. Add a `principals` entry for the control subject, shown as **Control subject** in the **Connect a gateway** dialog, and give it no services:

```yaml
allowed_services: []
```

The control token then maps to a principal without reaching any service. If the entry is missing, the control token gets 403 and the connection check reports that the gateway rejects everything.